A backend developer is choosing how clients will authenticate to her remote MCP server. She has found guidance on two auth flows and wants to know which edition of the protocol specification it reflects before she builds on it.

The guidance is `auth.md`, a reference file of the `build-mcp-server` skill in the mcp-server-dev plugin, published in Anthropic's claude-plugins-official repository. It covers the auth flows abbreviated DCR and CIMD. According to the skill's `versions.md`, what `auth.md` says about the status of CIMD and DCR rests on the MCP spec dated 2025-11-25. The statements sit at lines 20, 24 and 41 of `auth.md`. The plugin lists this among its version-sensitive claims, the ones to check first when the skill is updated, and it was last verified in 2026-03. She can read those three lines against the spec of that date.